**Q: I'm trying to get a feel for how long Zoom Scribe's fast mode takes on real video files. Has anyone written down numbers?**

The `scribe` skill in the partner-built Zoom plugin for Claude records observations from a deployed sample using fast mode, the synchronous single-file call of Zoom AI Services Scribe:

- A ~17.2 MB MP4 completed in about 26 seconds.
- A ~38.6 MB MP4 completed in about 26–37 seconds.
- A ~59.2 MB MP4 completed in about 32–34 seconds on the backend.

At the largest size, some ~59.2 MB browser requests still surfaced as a frontend `504`, while backend logs later showed `200`. These figures are the skill's sample observations, separate from the formal fast-mode limits of `100 MB` and `2 hours`.